At least 10x quicker, using a few lines of code: that is how Vibecode CEO Ansh Nanda described standing up infrastructure whose setup could previously take weeks or months. The old process meant manually running large language models in sandboxes, managing their lifecycle, equipping them with tools, and overseeing execution. Nanda attributes the change to Claude Managed Agents. Anthropic's case study says he expects it to bring a new wave of AI-native applications from developers as well as vibe coders, people who build software by describing it to an AI.